Claude Science, the beta feature that brings scientific research tools to Claude, is rolling out on five plans: Pro, Max, Ultra, Team, and Enterprise. Two of those plans carry an extra condition. On Team and Enterprise, the feature has to be turned on by an Owner or Primary Owner, who does so in Organization settings > Claude Science, before members can use it.